`max_tokens`, the Claude API limit on a single response's length, should be set to 64,000 for agentic work. When one cut-off attempt is costly, raise it to 128,000, which is the maximum. Responses that large should be streamed. If a response comes back with `stop_reason: max_tokens`, meaning the cap ended it, the application should treat that response as a failure.